A release that changes `system` or `tools` is an edit to every Claude conversation already running, as far as the preserved-thinking prefix check is concerned. That check asks whether the conversation before a replayed `thinking` block is unchanged since the block was produced. The rule extends to the repair itself: the fix that makes a harness append-only, so that it only adds new content and leaves sent content alone, can also be such an edit when it is shipped into conversations that are in progress.